**Team conventions for labels, notes and numbers in hillclimb eval data**

These rules apply to any adapter we write for hillclimb state schema v2, the `state.json` format rendered into `report.html`. An `Example` is a test case, and a `RepResult` is one repetition of a variant on that case.

**Rule 1: `split` is not a free label.** The field is optional, and its only values are `"train"`, `"val"` and `"test"`. A name such as "holdout-march" does not fit there; record it as a later tag or in `meta`.

**Rule 2: the first tag is deliberate.** The report UI clusters rows by `tags[0]`, and the remaining tags serve as secondary filters. Do not sort the array alphabetically, since its order carries meaning. Code ported from schema v1 should move the old singular `category` value into the first position.

**Rule 3: case-level extras go in `meta`.** This optional object accepts arbitrary sidecar data under any keys.

**Rule 4: judge reasoning belongs to the rep.** A judge's rationale is stored in `RepResult.explanation`, where each metric id maps to a string.

**Rule 5: runtime measurements have their own map.** Cost, tokens and latency go in `RepResult.perf`, keyed by perf field id with numeric values.

```json
{
  "id": "refund-09",
  "prompt": "Draft a reply to this refund request.",
  "split": "test",
  "tags": ["refunds", "holdout-march"],
  "meta": { "difficulty": "high" },
  "results": {
    "v2": [{
      "scores": { "tone": 6 },
      "explanation": { "tone": "Polite, but the opening is abrupt." },
      "perf": { "cost_usd": 0.004, "tool_calls": 0 }
    }]
  }
}
```